The MCP Infrastructure Working Group works on improving three shared services of the Model Context Protocol project. They are the planning service at https://plan.modelcontextprotocol.io, the voting service at https://voting.modelcontextprotocol.io and the meeting service at https://meet.modelcontextprotocol.io. Each service has current owners, and the Infrastructure WG makes its improvements together with those owners.